`zoomSdk.getSupportedJsApis()` is a method of the Zoom Apps SDK (`@zoom/appssdk`) that checks which APIs are available in the current Zoom client. It is called without arguments and returns an object with a `supportedApis` field. That field is an array of API names written as strings, for example `'getMeetingContext'` and `'shareApp'`.

```javascript
const { supportedApis } = await zoomSdk.getSupportedJsApis();
// Returns: { supportedApis: ['getMeetingContext', 'shareApp', ...] }
```